**`--continue` and background sessions in Claude Code**

`--continue` is the Claude Code flag that continues the most recent conversation, for example in a non-interactive `claude -p` call. Its handling of background sessions depends on their state. On Claude Code v2.1.257 or later, the flag opens a background session that has finished. A background session that is still running is not opened by `--continue`.